**Q: I'm reviewing a draft earnings update made with the earnings-reviewer plugin. What must be on the first page?**

Four things, under the formatting rules of the earnings-analysis skill in Anthropic's financial-services repository:

- The rating must be clear, in a form such as MAINTAIN OUTPERFORM or RAISE TO BUY.
- The updated price target must be prominently displayed.
- A summary table must show old and new estimates.
- There must be 3-4 paragraph-length bullets that use the ■ character.

In the skill's page 1 template, the rating and price target sit in the header, the ■ bullets carry bold headers and form the main content, and the Updated Financial Estimates table is at the bottom.